Twelve dollars, as a spending cap on a Claude Managed Agents session, is written `"1200"`, and five dollars is `"500"`. The figure is in cents, so a developer who thinks in dollars multiplies by 100. The cap is hard, and a session that reaches it pauses in the `idle` status. The figure belongs in `max_list_cost.amount` inside `{type: "limit", max_list_cost: {amount, currency}}`, the object passed as `budget` when the session is created. A session created without it can never gain one.